Price checks at five suppliers run one after another in a florist's ordering assistant, even though no check depends on another. The developer wonders whether Claude could fire them together and what shape the replies take.

Under programmatic tool calling, Claude calls custom tools from code in a code execution container. A tool that allows a code execution caller appears to that code as an async Python function, so independent calls can run in parallel with `asyncio.gather`. Each function accepts a single dict of arguments and returns a string, which is the text of the `tool_result` the developer sends back. Code from `claude-opus-5-6` might read:

```python
quotes = await asyncio.gather(
    get_price({"supplier": "north"}),
    get_price({"supplier": "south"}),
)
```

The `get_price` tool needs `allowed_callers: ["code_execution_20260120"]`, and the request needs code execution version `code_execution_20260120` or later.